A developer copies an example that creates a memory store for Claude Managed Agents and finds that the client object has no such member under `beta`. Moving to the newest SDK release is the remedy. Memory stores, workspace-scoped collections of text documents that last across sessions, are in public beta. After the upgrade, the Python entry point to look for is `client.beta.memory_stores`.

```python
store = client.beta.memory_stores.create(
    name="User Preferences",
    description="Per-user preferences and project context.",
)
```